**We registered an OAuth client with our MCP server ourselves. I assume Claude's custom connector dialog always needs both the client ID and a client secret?**

The secret isn't always needed. In the **Add custom connector** dialog, under **OAuth client**, choose **Your own OAuth client** (labeled **Use your own OAuth client** in some forms) and enter the client ID that you registered with the Model Context Protocol (MCP) server. Leave the secret blank unless your authorization server requires one.

GitHub is an example of a service that does require it. For a toolset or read-only URL of GitHub's remote MCP server, you enter your GitHub App's client ID and client secret together, because GitHub doesn't issue a token without the secret.